**I'm writing a test fixture for a Claude Tag Bundle and guessed at `name` and `prompt` as keys. Close?**

Not quite: the keys are `display_name` and `instructions`. In the Claude Tag API (beta, for Claude Enterprise organizations only), a Bundle is a named set of access with optional instructions for Claude, and its object looks like this:

```json
{
  "type": "bundle",
  "id": "capp_011CZkZjLP1cWxj5EtMmdgbq",
  "display_name": "Support tools",
  "description": "Issue tracker and the support runbooks repository.",
  "instructions": "Check the support runbooks before you answer a customer question.",
  "created_at": "2026-09-12T08:15:30Z",
  "updated_at": "2026-09-30T13:02:47Z"
}
```

That makes seven fields: `type`, whose value is `"bundle"`, then `id`, `display_name`, `description`, `instructions`, `created_at`, and `updated_at`. The `id` starts with `capp_`.